A small accounting firm's client portal sends monthly summaries as plain text from Claude. Clients keep asking for real files: a spreadsheet they can sort, or a slide deck for their board. The developer has started writing a long system prompt that tries to teach Claude how office files are put together, and it grows with every new format.

Claude Platform offers pre-built Agent Skills for this kind of work. They extend Claude's capabilities with specialized expertise for tasks such as creating documents, analyzing data, and processing files, which covers what the portal needs.

In the Claude API, a request names the Skills that Claude can use in the `container` parameter of the Messages API, under `container.skills`. It must also enable the code execution tool in `tools`, because Skills require code execution, and it must use a model that supports that tool.